Claude Enterprise cost controls, and the broader question of how to approach a deployment of Claude across a whole organization, are the subject of a 45-minute practical session hosted by Anthropic. The session includes demos of the important settings as it goes along. It can be watched on demand under the title "Scaling Claude with Cost Controls."